A bookkeeper newly hired by a US electronics manufacturer has to choose how to group costs on the profit and loss report: by what was bought, or by which part of the business spent it.

The financial-statements skill in Anthropic's finance plugin answers this in its GAAP reference for the income statement (ASC 220 / IAS 1). Expenses are classified either by nature or by function. By nature means categories such as materials, labor and depreciation. By function means COGS (cost of goods sold), R&D (research and development), S&M (sales and marketing) and G&A (general and administrative). The skill says function is more common for US companies.

Choosing function brings an added requirement. According to the skill, a company that classifies expenses by function discloses depreciation, amortization and employee benefit costs by nature in the notes, so the bookkeeper would prepare that note disclosure as well.